Fewer than 10 seats was the typical size of a nonprofit's Claude deployment, according to figures Anthropic gave on October 26, 2026: more than 75% of the 25,000-plus nonprofits using Claude fell below that number. Small, local organizations like these were the group Anthropic thought would see the biggest impact from that day's release, the Claude for Nonprofits plugin.